A project in Claude Cowork can be created from a working folder, meaning the local folder of files that Claude has been given access to. For performance reviews, this is the recommended step for someone who administers the cycle each half. With a project built from a folder such as People/perf-cycle, the framework, the instructions and the memory stay attached.